The 1Password integration for Claude, a beta that lets Claude sign in with 1Password logins during browser tasks, needs setup before use. A user installs and sets up the required apps and extensions, and connects 1Password in Settings > Connectors. Team and Enterprise plans have an earlier step: an Owner or Primary Owner turns the integration on first.